The legal-clinic `deadlines` skill, in Anthropic's claude-for-legal repository, makes a hard stop at cold-start when `references/plausibility-bands/{state}.md`, the file of typical deadline ranges, does not exist for the clinic's jurisdiction. It tells the supervisor that it can still track deadlines but cannot sanity-check them. Falling back to the CA table for a non-California clinic is forbidden. If the supervisor acknowledges the gap and proceeds, review should treat dates as unchecked, and every entry is written with:

```
warnings: no-plausibility-band
```